**I've mounted `ca.pem` and set `SSL_CERT_FILE` in `.env` for our Docker Compose self-hosted Claude Managed Agents server. Anything left to run?**

Yes, recreate the server container as the last step of mounting your private certificate authority's certificate:

```bash
docker compose up -d --force-recreate cma-server
```

Two conditions apply. Run it in a terminal where no `ANTHROPIC_`, `CMA_`, `SSL_CERT_`, or proxy variables are set. Also use the same `COMPOSE_FILE` value or the same `-f` options that started the stack. Once that's done, allow the Model Context Protocol (MCP) host whose certificate your authority signed by adding it to `mcp.allowed_hostnames` in the settings file, and apply that change.